A report at a furniture retailer has started taking far too long. Aiko, the database engineer on call, needs to see how the slow query is being executed and whether the whole cluster is struggling. Next week she also has a large product catalog to import. The retailer's data lives in Aurora DSQL, and she would like Claude's help on all of it.

The Databases on AWS plugin in the Claude marketplace includes a component named dsql, meant for building with Aurora DSQL, which the listing calls serverless, distributed SQL. According to the listing, dsql covers seven tasks: managing schemas, executing queries, handling migrations, diagnosing query plans, diagnosing cluster performance, loading data, and developing applications. Aiko's slow report falls under query plan and cluster performance diagnosis, and her catalog import falls under loading data. She gets dsql as part of the plugin, through the Add to Claude link on its page.